Olu maintains the service that mints short-lived gateway tokens, and he is estimating how often developers' machines will call it once Claude Code fetches header values through a script.

With `customHeadersHelper`, the Claude Code setting (v2.1.341 or later) that runs a command to generate HTTP headers, the output is cached. Claude Code reruns the command for a request in three cases:

- The cached headers are more than five minutes old, or older than the interval set in the `CLAUDE_CODE_CUSTOM_HEADERS_HELPER_TTL_MS` environment variable.
- A JSON Web Token (JWT) in the headers will expire within 30 seconds, provided it had more than 30 seconds left when the command printed it.
- The request fails with `401` or `403`.

After a `401` or `403`, Claude Code resends the request once, and only if the new headers differ from the old ones. Olu can tune the first case through the environment variable.